On the AWS side, a team preparing to apply needs CLI version 2.42.0 or newer, a role granting `sts:TagGetWebIdentityToken` and `sts:GetWebIdentityToken`, and an account that carries its customers' traffic. An account with zero data retention is unsuitable, as is one with EFS for the team's own traffic. On the Anthropic side, the team needs an organization and an Organization Admin sign-in on the `ant` CLI. Both account teams, Anthropic's and AWS's, must permit the application. Together these qualify a company that serves Claude to end customers to apply as an Enterprise Frontier Safeguards (EFS) platform on Amazon Bedrock.